The Candid connector handles local funder searches in Claude by applying filters. For the prompt "Find foundations in California that fund youth education programs," Claude searches with a location filter and a subject filter. The matching foundations come back with links to their Candid profiles, their mission focus, and details of their transparency seals, which are Candid's Platinum, Gold, Silver, and Bronze levels. The connector is in beta, and all paid Claude plan users can use it.